An engineer at an online furniture shop inherits a catalog agent whose sandbox scripts do many odd jobs against Claude's API. She wants a checklist of which ones are at risk.

The agent runs on Claude Managed Agents (beta) in a cloud sandbox with `limited` networking and `api.anthropic.com` in `allowed_hosts`, so the Claude API restrictions on such sandboxes apply. They matter, for example, when sandbox code does any of these:

* Uses a key or token from another Claude organization
* Creates or updates agents, sessions, environments, or deployments
* Saves vault credentials or changes memory stores with API calls
* Redeems a fallback credit

Her search turns up a script that starts a new session for each product category and another that edits a memory store through the API. Both match the list, so she plans to move those calls out of the sandbox.